**With the Claude Agent SDK, do I send prompts to each sub-agent from my code? And do they all share one conversation?**

Neither assumption matches the design. The agent that you talk to as the developer is the main agent, and in the Python SDK you reach it through `client.query()` on a `ClaudeSDKClient`:

```python
await client.query("Do the thing")
```

Sub-agents work for that main agent. They are its workers, and they get spawned through the `Task` tool. Each one runs with isolated context instead of sharing a single context with the main agent. To tell the two roles apart, look at how each is reached: your code's `client.query()` call goes to the main agent, while the `Task` tool is what starts a sub-agent.